**Q: Does the build-mcp-server skill come with starter code for a remote server, or only advice?**

It comes with two scaffolding reference files. `references/remote-http-scaffold.md` holds a minimal remote server in both the TypeScript SDK and FastMCP, the Python framework, and the skill treats it as the portable option. `references/deploy-cloudflare-workers.md` is a Workers-native scaffold for Cloudflare Workers that the skill describes as the fastest deploy path. When the design is a remote HTTP server with no UI, the build-mcp-server skill, part of Anthropic's mcp-server-dev plugin, scaffolds inline from one of these two files and can finish the job itself.